**What exactly goes in the request body to flag a customer as eligible for zero data retention?**

Update their user profile with `POST /v1/user_profiles/{id}`, using the `platform-efs-attestation-2026-11-05` beta. Inside `policy_attestations`, set the key `efs_edc_20261119`. For a customer you matched against Anthropic's eligibility list, name the list version that you matched against:

```json
{"policy_attestations": {"efs_edc_20261119": {"type": "list", "eligibility_list_id": "elst_..."}}}
```

For a customer who meets criteria that Anthropic approved in writing, use the `policy` type:

```json
{"policy_attestations": {"efs_edc_20261119": {"type": "policy"}}}
```

Any other keys already in `policy_attestations` stay as they are after this zero data retention (ZDR) update.